At a hotel's front desk, three shifts share one computer login. After the app updated, Mei found that her connected services in Claude Desktop no longer worked, and she wondered whether to report an outage.

The hotel's third-party (3P) deployment uses connectors on a Claude apps gateway. After the Claude Desktop v5.11492.0 update (2026-11-12), some people with connectors on such a gateway needed to reconnect theirs once. This could happen on a computer login that several people share, as at Mei's desk. It could also happen on a login that used another sign-in method before the gateway.

Mei's fix is to reconnect her connectors, a one-time step after this update. Not everyone on the gateway was affected, so a colleague in the back office may have noticed nothing.